Before anyone writes code, a team lead at a travel company is sketching an MCP server with fifteen tools that all call the same web API and all format their results in similar ways. She wants to know what belongs outside the individual tools.

The Python guide in Anthropic's mcp-builder skill says an implementation "MUST prioritize composability and code reuse" and names five things to extract:

- reusable helper functions for operations used across multiple tools
- shared API clients for HTTP requests, in place of duplicated code
- error handling logic, centralized in utility functions
- business logic, in dedicated functions that can be composed
- shared markdown or JSON field selection and formatting

The guide's complete example server follows this pattern. It has one `_make_api_request` function, described as reusable for all API calls, and one `_handle_api_error` function for consistent error formatting across all tools.